**Q: Beyond the deal-by-deal updates, what big-picture view does the weekly review in Anthropic's deal-tracker skill give?**

The weekly review includes a pipeline summary with four parts. As defined in the deal-tracker skill of the investment-banking plugin (repository anthropics/financial-services), it covers total active deals by stage, deals at risk, new mandates or pitches in the pipeline, and expected closings this quarter. For deals at risk, the skill names missed milestones and stalled processes as what to look for. This summary belongs to Weekly Deal Review, the fourth step of the skill's workflow, and it accompanies the individual updates that Claude writes for each active deal.